**`char_begin.name` in the Hardware Buddy BLE protocol**

`char_begin.name` is the name field in the `char_begin` command, which the Claude desktop app sends to a Hardware Buddy device to open a folder push (the transfer of a folder dropped on the Hardware Buddy window). Its value is whatever the dropped folder is called. The one exception is a folder that contains a `manifest.json` with a `"name"` field, in which case that field's value wins.

```
{"cmd":"char_begin","name":"bufo","total":184320}
```